An engineering manager oversees a repository that mixes JavaScript, Python scripts and automated build workflows. Before recommending a checker for Claude's edits, she wants to know whether it recognises dangerous code across that mix.

The marketplace listing for the Security Guidance plugin says that it detects eight major vulnerability categories. The ones it names include:

- command injection in GitHub Actions workflows
- unsafe `child_process.exec()` calls
- `eval()` and `new Function()` usage
- XSS (cross-site scripting) vectors like `dangerouslySetInnerHTML` and `innerHTML`
- Python pickle deserialization risks
- `os.system()` command injection

The listing introduces these items with the word "including", so they illustrate the eight categories. They touch each part of the manager's repository: workflow files, JavaScript and Python. Security Guidance scans for such patterns when Claude writes or edits files, before the changes are applied.